**Trying an MCP tunnel before you have a server of your own**

No MCP server yet? A Docker Compose deployment of MCP tunnels on Claude Platform (research preview) can be tested with the sample Python server, `hello_server.py`. Add one more service to `docker-compose.yaml` based on `python:3.13-slim`, with `working_dir: /app`, the volume `./hello_server.py:/app/hello_server.py:ro`, and the command `sh -c "pip install --quiet mcp && python hello_server.py"`. In the proxy config, the route `echo: http://hello-mcp:9000` sends the `echo` subdomain to port 9000 on a host named `hello-mcp`, so the new service takes the name `hello-mcp`.